**Code review: a batch cleanup helper in Go**

A teammate submitted this helper, which uses the Claude Go SDK to stop one Message Batch (a group of Messages API requests processed asynchronously) and print the IDs of the existing batches.

```go
err := client.Messages.Batches.Cancel(ctx, batch.ID)

iter, err := client.Messages.Batches.ListAutoPaging(ctx, anthropic.MessageBatchListParams{Limit: 20})
for iter.Next() {
    fmt.Println(iter.Current().ID)
}
```

**Comment 1: missing third argument.** `Cancel` expects a params struct after the batch ID, empty or not. Add `anthropic.MessageBatchCancelParams{}`.

**Comment 2: `Cancel` has two results.** It returns the batch along with the error. Keep the batch, because logging its `ProcessingStatus` shows `"canceling"`.

**Comment 3: the return values of `ListAutoPaging` are wrong too.** Here the mistake runs the other way: there is no second `err` result, only the iterator.

**Comment 4: `Limit` needs the helper.** Write `Limit: anthropic.Int(20)` in place of the bare `20`.

**Comment 5: listing errors are dropped.** The draft never asks the iterator whether it failed. Call `iter.Err()` after the `iter.Next()` loop.

The `Next()` and `Current().ID` loop body is correct as written. Revised version:

```go
canceled, err := client.Messages.Batches.Cancel(ctx, batch.ID, anthropic.MessageBatchCancelParams{})
if err != nil {
    log.Fatal(err)
}
fmt.Println(canceled.ProcessingStatus) // "canceling"

iter := client.Messages.Batches.ListAutoPaging(ctx, anthropic.MessageBatchListParams{Limit: anthropic.Int(20)})
for iter.Next() {
    fmt.Println(iter.Current().ID)
}
if err := iter.Err(); err != nil {
    log.Fatal(err)
}
```